Needing REPL state to persist, or needing code in Claude's sandbox to call the request's other tools (programmatic tool calling), settles which Claude API code execution tool version to use: `code_execution_20260120` or later. Claude Haiku 4.5 is an exception, because it lacks both features whichever version is named. Where Bash commands and file operations are enough, identical behavior across all supported models comes from `code_execution_20250825`, written in Python as:

```python
tools=[{"type": "code_execution_20250825", "name": "code_execution"}]
```